Five categories of information are considered worth the space they take in a CLAUDE.md file, the project-memory file that future Claude sessions rely on. Configuration quirks are one, testing approaches that worked are another, and package relationships are a third. The remaining two are gotchas or non-obvious patterns, and the commands and workflows that have been discovered. This list comes from update-guidelines.md, a reference file of the claude-md-improver skill in Anthropic's claude-plugins-official GitHub repository.